A newsletter tool suggests subject lines in short sessions where the writing model asks a stronger model for input once, occasionally twice. A developer copied a money-saving setting from a colleague's long-running agent, and costs rose slightly.

The setting was `caching` on the advisor tool definition, `{"type": "ephemeral", "ttl": "5m"}`. In the Claude Messages API's beta advisor tool (header `advisor-tool-2026-03-01`), it caches the advisor model's transcript between calls in one conversation. Whether it pays depends on the number of advisor calls:

- **Two or fewer calls:** the cache write costs more than the reads save.
- **Roughly three calls:** caching breaks even.
- **More calls:** the savings improve from there.

The newsletter tool should leave `caching` off, as any short task should. The colleague's long agent loop is the kind of workload where enabling it makes sense.